**I've finished all six programs in the cwc-workshops building-blocks code-along, from code execution through the memory tool. What does Anthropic's workshop suggest learning afterwards, and is it a different platform?**

It's the same platform: the building-blocks README says everything sits on the same API. It lists seven follow-up topics:

- Search results as content blocks, with citations back
- Structured outputs
- Agent Skills in the API
- MCP connector
- Prompt caching
- Message Batches
- Claude Agent SDK

By the README's estimate, each of these is worth twenty minutes, and it names the tool use docs as the place to start. The building-blocks folder itself is Code with Claude workshop material, which is not maintained and does not accept contributions.